Breaking skill usage out per member is done by adding `group_by[]=user_id` to `GET /v1/organizations/analytics/skills`, the Claude API's Get Skill Usage endpoint for Claude Enterprise organizations (scope `read:analytics`). Every resulting row then identifies its member with a tagged identifier like `user_...`. A request that does not group this way gets rows without the identifier. The field carrying it shares its name with the grouping dimension: `user_id`.